# Troubleshooting Reference: Checkpoints in the Zoom Linux Transcription Bot

The sample C++ code in the "Transcription Bot (Linux)" guide, part of the partner-built Zoom plugin for Claude, tests its results at several points. Each log message identifies the stage where the Zoom Meeting SDK bot failed.

**"InitSDK failed:"** appears when `InitSDK(init_params)` does not return `SDKERR_SUCCESS`, and the program returns 1. The setup before that call includes `zoom_sdk.h` and `<glib.h>`, uses `USING_ZOOM_SDK_NAMESPACE`, and sets three `InitParam` fields:

```cpp
init_params.strWebDomain = "https://zoom.us";
init_params.enableLogByDefault = true;
init_params.rawdataOpts.audioRawDataMemoryMode = ZoomSDKRawDataMemoryModeHeap;
```

The remaining checks run inside `onMeetingStatusChanged`, an `IMeetingServiceEvent` callback, once the status is `MEETING_STATUS_INMEETING`.

**"[ERROR] Cannot start raw recording:"** means the permission check failed. The guide states that the bot must be host or co-host, or have a recording token, and the code logs this and returns:

```cpp
auto* record_ctrl = meeting_service->GetMeetingRecordingController();
SDKError can_record = record_ctrl->CanStartRawRecording();
if (can_record != SDKERR_SUCCESS) {
    std::cerr << "[ERROR] Cannot start raw recording: " << can_record << std::endl;
    std::cerr << "Need: host/co-host OR recording token" << std::endl;
    return;
}
```

**"[ERROR] StartRawRecording failed:"** follows a passed permission check but an unsuccessful `record_ctrl->StartRawRecording()`. That call enables raw data access, and the code returns before subscribing to audio.

**"[ERROR] Failed to get audio helper"** is printed when `GetAudioRawdataHelper()` returns null.

**"[ERROR] Audio subscribe failed:"** is the last check, triggered when `audio_helper->subscribe(new TranscriptionAudioDelegate())` returns an error. A successful subscription prints "[BOT] Subscribed to audio successfully" instead.